`ant apply` has six flags, and it runs as part of the Anthropic CLI (`ant`) to keep Claude Platform resources as version-controlled files:

```
--dry-run
--yes
--force
--prune
--upgrade
--lock-file
```

During a run, the command infers what kind of resource each file is. Files may reference one another by path, and a file named `claude-lock.json` is involved. A CI setup exists for the command too.